Does a translation bureau's developer really have to chase an administrator for a credential just to rerun the initialization step? The bureau's glossary tools use a signing authority that the team supplied itself.

Not in this case. On Docker Compose, when setup for a Claude Enterprise MCP tunnel needs no token, as with your own certificate authority (CA), one command in the first host's deployment directory is enough:

```bash
docker compose run --rm -T setup
```

If setup does need a token, or the developer got a new setup token from an Owner, the prompting form is used instead:

```bash
(
  printf 'Setup token: '; read -rs API_TOKEN; echo
  export API_TOKEN
  docker compose run --rm -T -e API_TOKEN setup </dev/null
)
```

Neither form belongs on an added host, where setup can add a second CA and replace that host's certificate. Research preview tunnels need release 3.0.0 or later.